**Worked Example: One Session with AWS Agents for DevSecOps**

Suppose an engineer's production service has started failing. She has installed the AWS Agents for DevSecOps plugin in Claude Code and then configured her AWS credentials, which is the setup that the plugin's listing calls for. From here she uses natural-language prompts.

Her first message is "Investigate why my service is returning 500 errors". Production incidents are something the plugin investigates by querying the logs, metrics and traces held in whichever observability tools she has connected.

Next she asks, "What's alarming in my Grafana dashboards?" Telemetry queries are the work of AWS Ops Agent, one of the plugin's two agents. Grafana is one of five tools that this agent queries across, and the other four are Datadog, Splunk, New Relic and CloudWatch.

Turning to security, the area of the second agent, AWS Security Agent, she types "Scan this directory for security vulnerabilities". Scanning source code is one of the plugin's capabilities, and it can also apply auto-generated fixes.

Her last prompt is "Run a pentest against my staging endpoint". A pentest is a penetration test, which the plugin can run against live endpoints.

The session has touched three of the four purposes that the listing gives for the plugin: incident investigation, vulnerability scanning of code, and penetration testing. The fourth, which she did not use, is reviewing code and executing UAT (user acceptance testing) for release readiness.